**Design note: one tool catalog for TypeScript and Python agents**

*Context.* Two services share a catalog of Slack, GitHub and Jira tools served over MCP. One service uses the TypeScript Claude Agent SDK and the other uses the Python one. Both depend on tool search, which withholds tool definitions from the context window and loads them when the agent searches.

*Capacity.* Tool search accepts a catalog of up to 10,000 tools, so growth plans must stay within that number.

*Decision 1: treat names and descriptions as search text.* The search mechanism matches the agent's queries against each tool's name and description. Reviews of new tools will check both fields, because their wording affects whether a tool gets discovered.

*Decision 2: announce the categories in both services.* Each agent receives the same sentence about which kinds of tools it can search for. We attach it through `append` on the `claude_code` system prompt preset, which extends the preset's prompt and does not replace it. The option is spelled `systemPrompt` in TypeScript and `system_prompt` in Python, while the inner keys `type`, `preset` and `append` are identical.

TypeScript, in the argument to `query()`:

```typescript
options: {
  systemPrompt: {
    type: "preset",
    preset: "claude_code",
    append: "You can search for tools to interact with Slack, GitHub, and Jira."
  }
}
```

Python, through `ClaudeAgentOptions`:

```python
options = ClaudeAgentOptions(
    system_prompt={
        "type": "preset",
        "preset": "claude_code",
        "append": "You can search for tools to interact with Slack, GitHub, and Jira.",
    }
)
```

*Maintenance.* When a new category joins the catalog, the owning team updates the appended sentence in both services.